After moving to Claude Sonnet 5.6, a fleet-maintenance dashboard shows two new quirks. The panel that displays the model's reasoning stays blank and then fills all at once, and now and then a mechanic's note fails to come back as a properly shaped work order.

Both match how Claude Sonnet 5.6 and Claude Opus 5.6 behave. Thinking text requested with `display: "summarized"` arrives only when the thinking block ends, so the panel needs a placeholder until then rather than expecting a gradual feed.

The work orders rely on structured outputs, which hold a reply to a schema; strict tools do the same for tool calls. On these two models, either feature can stop with `schema_enforcement_failed`. The dashboard should check for that value and handle it as its own case before treating the result as a valid work order.